Importing a long history into a call center vendor's search index goes smoothly until the server starts refusing calls for coming too fast. The developer's loop reacts by sleeping one second and moving on to the next page.

Claude Platform's Compliance API signals this with 429 Too Many Requests, and the failed request can be retried. The loop needs two corrections. First, the pause should not be a guessed constant: `retry-after` gives a number of seconds, and the client waits that long before trying again. Second, the cursor, meaning the value that marks the client's place in paginated results, must stay where it was.

With both changes, the importer reads `retry-after`, waits out those seconds, and repeats the request for the page that was refused. It advances the cursor only after that page has actually arrived.